**Where the Hello World agent works and where its scripts go**

An agent needs a folder to work in, and this one may write JavaScript or TypeScript files to only one location. The working folder is `agent`, and the permitted location for those files is `custom_scripts`, a restriction enforced by a hook that intercepts tool calls. Running `mkdir -p agent/custom_scripts` creates both at once. The API key is supplied separately with `export ANTHROPIC_API_KEY="your-api-key"`. Those two commands make up the setup of the Claude Agent SDK Hello World example in TypeScript.